**When I inject a system-role entry into the Claude API `messages` list, can the user's new message come right after it?**

It can't. A mid-conversation system message, which is a `{"role": "system", ...}` entry inside `messages` on a model that supports the feature, has only two allowed positions with respect to what follows. Either it is the final entry in `messages`, or an `assistant` turn comes next. A user turn directly after it satisfies neither. So put the user's message first and the system entry after it, at the end of the list. On later requests the entry can remain in the history, with the `assistant` reply following it and the next user message after that reply.